`call-list` is a skill in Anthropic's Small Business plugin, kept in the GitHub repository anthropics/knowledge-work-plugins. It builds a small business owner's call list for the day. To do this it runs another skill in the plugin, `lead-triage`, to rank the top five leads most worth calling. It then supplies talking points drawn from the owner's email history, offers to block time on the calendar for the calls, and drafts follow-up messages.